Files, command lines, the gateway's stored sandbox definition and the worker's environment are four places where the session token never appears in the NVIDIA OpenShell demo for Claude Managed Agents in anthropics/claude-quickstarts. The token reaches the host inside the work item's `secret`, packed with other tokens, and `on-work.sh` discards all of those others. What remains travels over standard input to the worker in the sandbox, `ant beta:worker run`, which reads it using `--work-secret-file /dev/stdin`.